After a first round of testing, Beatriz, a grants coordinator at a nonprofit, has a folder full of results for the instructions her agent uses to draft funding summaries. She can't tell which file answers which question.

Iterating on an Agent Skill draws on three signals, and each one says something different. Failed assertions (verifiable statements about the output that were graded FAIL) point to specific gaps: a missing step, an unclear instruction, or a case the skill doesn't handle. Human feedback points to broader quality issues: the approach was wrong, the output was poorly structured, or the result was technically correct but unhelpful. Execution transcripts, the full logs of what the model did during each run, reveal why things went wrong. Beatriz has all three once grading and human review are finished.